# Troubleshooting a Prompt Evaluation Run

Prompt evaluation is the automated testing of a prompt against a set of test cases. The entries below apply the guidance of Claude Academy's course Claude with Google Cloud's Vertex AI to four situations.

**The evaluator returns rate limiting errors.**
Check how many requests the evaluator sends at once. The recommended starting point is low concurrency, meaning 1 to 3 concurrent requests, because API rate limits apply. A higher setting is appropriate only when no rate limiting errors occur.

**The first score is very low.**
A poor baseline, the score of your initial prompt, is not a fault to worry about. In the course's athlete meal-planning example, the first prompt averaged 2.3 out of 10 across 50 test cases, and its pass rate was 0.0 percent. The course describes that score as perfect for a starting point, because a low number leaves plenty of room to demonstrate improvement.

**The report lists many weak outputs and you cannot tell what to fix.**
Read the detailed feedback to identify specific areas where the prompt needs improvement. Compare multiple test cases and look for patterns. A flaw that recurs across cases is a systematic issue, while a flaw in a single case may be a one-off problem.

**The score moved after several edits and the cause is unclear.**
Return to a single change at a time. Make one edit, evaluate its impact, and then decide whether to keep it or try a different approach. Working this way shows which prompt engineering techniques work best for your specific use case.